**Design note: one conversation pipeline, interactive and batch**

Our harness replays multi-turn conversations, thinking blocks included, to Claude Opus 5.5 through both ordinary requests and the Message Batches API. It currently trims old messages, which counts as editing history. Claude's history-editing check fails a thinking block when the system prompt, tool list or an earlier message differs from what it was when the block was produced.

*Ordinary requests.* On Claude Opus 5.5, a failing request is sure to get a 400 if `thinking.block_binding.prefix_mismatch_behavior` is `"error"`, and may get it if we leave the field unset.

*Batch items.* An unset field does not fail an item. The blocks that fail the check are dropped or, on some models, can pass through. A batch with no errors therefore does not show that our history is intact. To make an item surface as `errored`, we must set `prefix_mismatch_behavior: "error"`, a field that requires the beta `thinking-binding-controls-2026-08-01`.

*Cloud accounts.* On Bedrock and Vertex, the possible 400 for an unset field covers accounts and projects that began using Claude there on or after August 31, 2026. One that started sooner may or may not see it. We will not rely on account age, since it does not exclude the error and the fix takes the same work everywhere.

*A separate job on an older model.* A summarizer on Claude Opus 4.6 uses extended thinking with a token budget, where the rule is `budget_tokens` below `max_tokens`. A budget of 10000 fails with `max_tokens=1000` and works with `max_tokens=16000`, so we use the latter.

*Decision.* Remove the message trimming so past turns are resent unchanged.